Why did a quote for a two-bedroom move get a poor score? A moving company's Claude-based agent calls a distance tool and a pricing tool, then writes a quote document, and the developer has been adding print statements to reconstruct what happened.

If the test was built with the `/claude-api build-eval` workflow, the full viewer of its `report.html` already shows this. On the Transcripts tab, clicking into the case reveals the whole exchange: the system prompt, every tool call with its result, and the model's response. The grade sits alongside, together with the reasoning of the judge, the model that scored the case. The quote document is an artifact, a file attached to the case, and it renders on the same tab once the case's `attachments` slots are filled.